Input token counts for a school-timetable builder climb faster than the visible chat can explain. The app runs on Claude Fable 5.1 and resends every assistant turn in full, including the thinking blocks that hold Claude's reasoning.

Preserved thinking accounts for this. It is the Claude Platform feature that decides which returned thinking blocks a model can use. On models that have it, Claude Fable 5.1 among them, usable blocks from earlier turns remain in context, and the Claude API bills them as input. A cost estimate has to count them.

Blocks that can't be used are treated differently. If the same history goes to Claude Opus 5.5, which can't read Claude Fable 5.1's blocks, the API drops them for that request and charges nothing for them. Blocks dropped because they are bound to another account are also unbilled.